Jonas writes data pipelines on a Linux laptop running GNOME. He had told his desktop to cut down on movement because sliding windows distracted him. After an update, most things that used to move in Claude Code stood still, and he wondered whether his terminal had broken.

Nothing was broken. Claude Code 2.1.354, released December 21, 2026, changed most animations to hold still on Linux when GNOME is set to reduce motion. The change covered most animations, so a few may still move. Version 2.1.353 had made the same change for the Mac's Reduce Motion setting.

Jonas likes the movement inside Claude Code even though he wants a calm desktop. To bring the animations back, he runs `/config` in Claude Code and turns off "Reduce motion".